After turning off everything he could in the privacy choices on claude.ai, a retired accountant opens his browser's list of stored site data and still finds entries for the site. He suspects that his choice was ignored.

One category of cookies on Anthropic's websites remains whatever he chooses: necessary cookies. Anthropic uses them to provide the basic functionality of its Services, and they cannot be refused. Their purposes include authentication, security and site preferences. The cookie opt-out preference is itself one of those site preferences, so his own choice falls within the necessary category.

He can compare the names in his browser with Anthropic's table of necessary cookies. Entries such as `sessionKey` (authentication), `lastActiveOrg` (preferences) and `__ssid` (security) belong there. The categories that are not necessary to deliver the Services are analytics cookies and marketing cookies.